On Monday morning a paralegal learns that her company is buying a small competitor. Term sheets, leases and supplier contracts are arriving, and she wants them held in one place so that later work covers this deal's files and not unrelated ones.

The piece of the GC AI plugin for Claude that fits is organize-matter. It groups documents into a GC AI project, which is also called a matter, so that later review and questions are scoped to that project. Its Claude marketplace listing gives the occasions for using it: when the user is starting a new matter, deal, or case, or wants a set of files kept and worked on together. An acquisition is a new deal, so she would group the incoming files first and run reviews and questions afterward.